**A NULL consent handler in `onCloudRecordingStatus`**

The `handler` argument of `onCloudRecordingStatus`, an `IZoomVideoSDKRecordingConsentHandler*` in the Zoom Video SDK for Windows, can be NULL. This is normal: it means consent is not required for that session, and not all sessions require it. The cloud recording example in the Zoom plugin (anthropics/knowledge-work-plugins) tests the pointer with `if (handler)` before it calls `accept()` or `decline()`.

```cpp
if (handler) {
    // Options:
    handler->accept();   // Accept recording
    handler->decline();  // Decline (will leave session)
}
```